**Q: Simplest way to ask Claude about a document through the Claude API, without building retrieval?**

Extract all of the document's text and put it in the prompt next to the user's question. A template can open with an instruction and wrap each part in its own tags:

```
Answer the user's question about the financial document.

<user_question>
{user_question}
</user_question>

<financial_document>
{financial_document}
</financial_document>
```

Replace `{user_question}` and `{financial_document}` with the real question and the extracted text. This is the straightforward alternative to Retrieval Augmented Generation (RAG), the technique that sends only relevant chunks of a document. It has serious limitations, though: prompt length has a hard limit, very long prompts reduce effectiveness, and larger prompts cost more and take longer to process.